Priya builds an internal research tool for a consulting firm. Her Python script starts a Claude Managed Agents session with an Outcome (a task plus a rubric that a separate grader agent checks), and she wants to see progress while the work happens instead of staring at a silent terminal.

Managed Agents, which is in beta, exposes a session event stream. The Claude Cookbook opens it in the Anthropic Python SDK as a context manager, passes the beta flag, and branches on each event's `type`:

```python
BETAS = ["managed-agents-2026-04-01"]

with client.beta.sessions.events.stream(session.id, betas=BETAS) as stream:
    for ev in stream:
        if ev.type == "agent.tool_use":
            print("tool:", ev.name)
        elif ev.type == "span.outcome_evaluation_start":
            print("grading begins")
        elif ev.type == "span.outcome_evaluation_end":
            print(ev.result)
            if ev.result in {"satisfied", "max_iterations_reached", "failed", "interrupted"}:
                break
```

Here `client` is `anthropic.Anthropic()` and `session` is her existing session. Those three event types let her follow each phase of the grade-and-revise loop.